**Before and after: five behaviors that Claude Code 2.1.300 replaced**

Several changes in Claude Code 2.1.300 are easiest to learn against what came before.

| Area | Before 2.1.300 | In 2.1.300 |
|---|---|---|
| `agent.spawn` mod hook and workflow agents | Could only refuse them | Can rewrite their `prompt` and `model` |
| Background commands at exit | Could be left running in fullscreen mode | Force-killed if still running 1.5 seconds after being asked to stop |
| `claude gateway` with an unusable `desktop:` policy key | Started with a warning | Stops at start and names the key |
| `--sandbox` and `--no-sandbox` on `claude remote-control` | Had no effect | Removed; passing either exits with an error |
| A workflow carried into a background session | Run from the handoff file | Resumed through the Workflow tool's approval |

Two of these rows turn a tolerated mistake into a stop. The gateway check applies to `desktop:` keys that Claude Desktop cannot use from a gateway, and the message names the offending key. The sandbox flags never did anything, and the way to sandbox sessions is the `sandbox.enabled` setting.

Two rows involve workflows. A mod, which extends Claude Code through hooks, can now alter the prompt and model of a workflow agent in `agent.spawn`. A background session that carries a workflow goes through the Workflow tool's approval to resume it.

The remaining row concerns cleanup. Claude Code still asks background commands to stop when it exits, and any that are running 1.5 seconds later are killed by force.